**Q: Which class holds the prompt and settings for a Claude call in Java, and what's that `L` I keep seeing after the token number?**

The class is `MessageCreateParams`, imported from `com.anthropic.models.messages`, and the Anthropic Java SDK has you assemble it with a builder:

```java
import com.anthropic.models.messages.MessageCreateParams;

MessageCreateParams params = MessageCreateParams.builder()
    .model("claude-opus-5-6")
    .maxTokens(16000L)
    .addUserMessage("What is the capital of France?")
    .build();
```

`.model(...)` selects the model, `.addUserMessage(...)` supplies the prompt, and `.build()` completes the object. The `L` in `16000L` is Java's suffix for a `long` literal, which is how the `.maxTokens(...)` value is written.

Watch the import. A second `MessageCreateParams` exists in `com.anthropic.models.beta.messages` for `client.beta().messages()`. The one shown here goes with `client.messages()`, where you send it using `client.messages().create(params)`.